More than two dozen sources of contact data, given as "25+ data providers", feed the waterfall enrichment that one Claude marketplace listing describes as its way of supplying verified emails and phone numbers. By the listing's own account, the same plugin also handles the step before enrichment, finding prospects, and the step after it, exporting what was found. The plugin is FullEnrich.